**Q: We've got a part with thin volume. Can I get the `supplier-quote-request` skill in Claude for Manufacturing to pad the forecast a bit for better pricing, or just leave the volume off?**

The skill rules out both. Its instruction to Claude in Step 3 is "Never inflate a forecast to get a better price." Any forecast that goes into the request is labelled as a forecast.

Leaving the volume off is not allowed either. Where a part has no usage history, this skill in Anthropic's plugin tells Claude to say so in the request rather than omit the volume. Its example wording for that case is "no purchase or receipt for this material in the window searched, 2026-06-01 to 2026-08-31."